The smb-onboard skill in Anthropic's Small Business plugin tells Claude to ask about a tool category, such as bookkeeping, and connect whatever the owner names. If the owner has nothing in that category, Claude is to say what the zero-connector path, meaning work done with no tool connected, gives them. It then names the category rather than a product, as in "once you have a bookkeeping tool connected, this gets deeper."